**tmux and OSC 7501 status reporting in Claude Code**

tmux changes where Claude Code looks for OSC 7501 Program Status Protocol support, the protocol through which a terminal shows whether a session is working, waiting on you, or done. Inside tmux, Claude Code checks tmux for support instead of your terminal. The tmux option `allow-passthrough` has no effect on that check. To see a session's status in a terminal that implements the protocol, start the Claude Code session outside tmux, using Claude Code v2.1.295 or later.